1Password for Claude is an integration, in beta for paid Claude plans using Claude Desktop on macOS, that lets Claude finish browser tasks requiring a sign-in. It draws on logins the user has already stored in 1Password. The 1Password app, not Claude, places the credential directly into the web page, which means the password and any one-time code are never shown to Claude. The feature depends on Claude in Chrome.